**Pairing session: a mail relay with no sign-in, an Arm host and the quickstart**

Two engineers were adding email to self-hosted Claude Managed Agents on Docker Compose, so that risk detection could later send its alerts.

**Priya:** We use the quickstart's mock sign-in provider. Where does the `mail` block go?

**Tomás:** In `compose.config.oidc.yaml`, which is the settings file for that provider. The block takes `host`, `from`, a `recipients` list and `username`.

**Priya:** Our relay doesn't ask anyone to sign in.

**Tomás:** Then leave `username` out and set no password. With a sign-in, the password would go in the environment as `CMA_MAIL__PASSWORD`, never in this file.

```yaml
mail:
  host: smtp.example.com
  from: cma-server@example.com
  recipients:
    - alerts@example.com
    - oncall@example.com
```

**Priya:** Saved. Can I restart from this terminal?

**Tomás:** Only if it has no `ANTHROPIC_`, `CMA_`, `SSL_CERT_` or proxy variables. Keep the `-f` options or `COMPOSE_FILE` value that brought the stack up, and run `docker compose up -d --force-recreate cma-server`. You want `healthy` from `docker compose ps cma-server`. Anything else, read `docker compose logs migrate cma-server`.

**Priya:** Healthy. How do we know that mail leaves the server?

**Tomás:** The `cma-server` binary has a `check-mail` subcommand. Give it `-config` and `-to`, and it sends a test email and says whether the SMTP server accepted it. The usual directory is `linux_amd64`, but this host is Arm, so it's `linux_arm64`.

```bash
docker compose exec cma-server /opt/cma-server/bin/linux_arm64/cma-server check-mail \
  -config /etc/cma-server/config.yaml -to alerts@example.com
```

**Priya:** Accepted.

**Tomás:** Run it again with `oncall@example.com`. Each recipient gets its own test.